Being able to select Claude Fable 5 or another Covered Model in Claude Code doesn't show that the session is covered by Anthropic's Business Associate Agreement (BAA). Covered Models, which need 30-day data retention, are reachable in setups where protected health information (PHI) must be kept out. Two such setups involve Claude Code on standard retention: running it through a first-party (1P) API organization, and running it through Claude Enterprise when the HIPAA configuration hasn't been applied to Claude Code (local mode) and Cowork (local mode).